"You're on Anthropic's list, so it's switched on" is the email that an account manager at a contract-negotiation app wants to send to a client. The developer who ran the comparison stops it.

A match on Anthropic's zero data retention (ZDR) eligibility list doesn't turn on ZDR by itself. Two jobs remain for the app's company: marking the client, known as an end customer, as eligible, and separating that customer's traffic from the traffic of ineligible customers. The email also shouldn't assign the client any homework, because end customers don't have to do anything.

The developer's comparison script should save three things for each end customer: the list version's ID (which starts with `elst_`), the date and the result. The ID has a later use, since marking an end customer as eligible requires it.